A trial database is locked for analysis once two conditions are met: all queries are resolved and monitoring is complete. Queries arise automatically, when the system finds missing or inconsistent data, or manually, when a monitor raises them. Each is answered by the site with a correction or an explanation and closed by a monitor or data manager. Before go-live, the database undergoes user acceptance testing. This is the data management guidance in Anthropic's clinical-trial-protocol skill (`anthropics/life-sciences`).